**Q: I'm writing a little script that Claude runs through the Bash tool, and I'd love to match its logs up with what my hooks record. Does the script have any way of knowing which Claude Code session it's in?**

Have it read `CLAUDE_CODE_SESSION_ID`. Claude Code 2.1.132 added that environment variable to the Bash tool's subprocess environment, so commands the Bash tool launches can see it. Its value matches the `session_id` that is passed to hooks, which gives you a shared identifier: log `session_id` from your hooks, log the variable from your script, and the two line up.

```bash
echo "$CLAUDE_CODE_SESSION_ID"
```